An application that sends the beta header `computer-use-2025-01-24` with `computer_20250124`, or `computer-use-2025-11-24` with `computer_20251124`, is on a beta version of the Claude API's computer use tool. The stable successor to both works without a header, and its type is `computer_toolset_20260801`. Browser use has no such history, because that tool began with `browser_toolset_20260801`.